Would you hand this organization everything in your sandboxes? That is the test to apply before allowing its API keys and access tokens to work there like those of the organization running the session, because malicious sandbox code could then send it your data. The allowance also has gaps: triggering a Claude Code routine in another organization still has to move out of the sandbox, even for a trusted one, as do calls that fail with any organization's key. In Claude Managed Agents (beta), this allowance is the trusted organizations list, for code that has to use such credentials.